# How to require one non-author person on every path with Claude Approvals

Claude Approvals reads a policy file in a GitHub repository and reports, through the **Claude Approvals** check, who must approve a pull request. These steps make the check ask for one person other than the authors, whatever files change.

**1. Protect organization rules first.** If an organization policy exists, a rule added in the repository can replace the organization's rules, including stricter ones. Set `nested: inherit` on each organization rule that must stay in force, and do it before adding the repository rule. That setting affects every repository that the organization rule matches.

**2. Add the rule to a root policy file that you enforce.**

```yaml
# .claude/approvals.yml
version: 1
rules:
  - purpose: "A change takes one person who isn't an author."
    paths: ["**"]
    nested: inherit
    verdict:
      claude: comments
      seats: [{ count: 1, from: [humans, "!pr/authors"] }]
    advisory: [claude/code_review]
```

**3. Keep the parts that do the work.**

- The rule has no `if` and no `override`, so no classifier's answer can change it.
- `claude: comments` stops Approvals from posting Claude's approval.
- `advisory: [claude/code_review]` keeps automatic Code Reviews.
- `nested: inherit` extends the rule to directories that have their own policy files. A parent policy file can still bypass the rule with `nested: bypass`.

**4. Raise the bar where needed.** For paths that call for more reviewers, copy the rule, narrow `paths`, and increase `count`.

**5. Require the check.** The check blocks a merge only when it is a required check in GitHub.